**`Parentheses in an MCP rule work only in deny and ask rules on one tool`**

`Parentheses in an MCP rule work only in deny and ask rules on one tool` is a Claude Code message about permission rules for MCP tools. It sets two conditions for using parentheses in such a rule. The rule has to be a deny rule or an ask rule, which excludes allow rules, and it has to apply to a single tool.